# Worked example: tidying a reports folder with Cowork on Claude for Government

An analyst opens Claude Desktop on Claude for Government. The app uses the **Standard** home, and the laptop can run Cowork, the mode for longer tasks with a local workspace folder. She types a request on the home screen, and under those two conditions her message starts a Cowork session.

She attaches a local folder of monthly reports and asks Claude to rename the files by date and write an index.

**What the sandbox receives.** Cowork's sandbox is a dedicated local virtual machine. It gets the entire reports folder as a filesystem mount, including files she didn't mention in her request.

**Where each step runs.** The agent loop runs in the Claude Desktop application on her laptop. So do the built-in file tools, and so would web fetch or the connector client if the task called for them. When Claude writes a renaming script and executes it, the script runs in the virtual machine.

**What the script can touch.** Shell commands in the sandbox can work on the attached reports folder, on a scratch area, and on read-only reference material such as skill and plugin directories. A budget folder that she left unattached belongs to the rest of her files, and shell commands cannot work on it.

**The result.** Because the folder is mounted, the new file names and the index are written straight to the folder on her disk.